**Leftover `tool_use` blocks at cancellation time**

Claude's latest response calls `wait`, and then the user cancels the job it was waiting on. The message that the application writes next needs two things: the `failed` result that ends the async tool call and an answer to the open `wait` call. The Claude API guidance is to reply `A result arrived.` to that held wait call. Any other unanswered `tool_use` block in the last response is likewise answered in that message.